**`refreshBefore: null`**

`refreshBefore: null` in an `events/subscribe` response grants a webhook subscription no expiry under the MCP Events Extension proposal (SEP-3415, 2026-10-05). Such a subscription persists until the client calls `events/unsubscribe` or the server terminates it.

```jsonc
// request (excerpt)
{ "ttlMs": null }
// response (excerpt)
{ "refreshBefore": null }
```

A server MUST NOT return `null` unless the client suggested `ttlMs: null`, because no expiry exceeds every finite suggestion. A server that doesn't want to grant it returns a finite timestamp.